**The `startDirectory` field of an `sshConfigs` entry**

`startDirectory` is a field that an administrator can add to an `sshConfigs` entry, the definition of a ready-made SSH connection, in Claude Desktop 20.12914.0 or later. It names the folder on the host in which new sessions begin. The value has to start with `/` or `~/`. Setting it does not remove the step in which users confirm that they trust the folder.

```json
{
  "id": "build01",
  "name": "Build server",
  "sshHost": "build01.dev.example.com",
  "startDirectory": "~/projects"
}
```